Preserved thinking places a shape requirement on the `thinking` blocks that a replayed Claude API conversation keeps: they must form one contiguous window of the original sequence. The rule holds on models with the check, including Claude Sonnet 5.5 or later and Claude Mythos 5.1. Dropping blocks from the front is accepted, dropping from the back is accepted, and doing both is accepted. Removing a block from the middle, or reordering blocks, fails the block that follows the gap.